**Keeping tool traffic inside your network**

When tool calls from a Claude Code self-hosted environment (Team and Enterprise plans, public beta) have to remain within your network, claude.ai connectors such as GitHub, Slack, and Linear are the wrong fit. Anthropic invokes them from its own infrastructure, by way of `api.anthropic.com`, rather than from the runner you host. The workaround is to supply the same tools from the runner itself: run equivalents as local MCP servers on the runner image and use those in place of the connectors.